# What is at stake in an SSH host's AWS folder

Which AWS account gets the Claude Code engine's requests, and which `credential_process` program runs unsandboxed, both depend on files stored on the host in Claude Desktop SSH remote sessions on Amazon Bedrock. These are the AWS `config` and `credentials` files. They belong in a dedicated folder right under the home directory (`~/.aws`, for example), free of project files, as regular files instead of links. Read and write access to the files and folder should be limited to the signing-in user, and expiring credentials are preferable. To stop sessions from opening in the home directory itself, administrators set `allowedWorkspaceFolders`.